**How to ask Claude about a PDF with the Files API in Rust**

The Files API lets a program upload a file once and then point to it by ID in a message. In the Anthropic Rust SDK it lives under `client.files()`, and it needs no beta header. These steps summarize a PDF stored on disk.

1. Describe the file. `Upload::from_path` is async, so await it, then chain `content_type()` to declare the MIME type.
2. Send it with `client.files().upload(upload)`. The object that comes back has an `id` field.
3. Build a user message that holds a document block made from that ID, followed by a text block with the instruction. The document block is converted with `.into()` before it goes into the array.
4. Create the message through the ordinary Messages API and print the reply with `.text()`.

```rust
use anthropic::Upload;
use anthropic::types::messages::{ContentBlockParam, DocumentBlockParam};

let upload = Upload::from_path("report.pdf").await?.content_type("application/pdf");
let file = client.files().upload(upload).await?;

let question = MessageParam::user([
    DocumentBlockParam::from_file_id(&file.id).into(),
    ContentBlockParam::text("Summarize this report."),
]);
let params = MessageCreateParams::new("claude-opus-5-6", [question], 16000);
println!("{}", client.messages().create(params).await?.text());
```

Two clients of the same `client` value appear here. The upload goes through `client.files()`, while the question to `claude-opus-5-6` goes through `client.messages()`. The value that joins the two calls is `file.id`, which the message carries in place of the PDF's contents.